Datadog is described on the Claude Marketplace as "an autonomous observability and security platform". The description comes from the listing for its product Datadog Agent Observability, which names two groups of users, engineering teams and security teams. According to that listing, these teams use Datadog to monitor four kinds of things in one place: applications, infrastructure, agents and models.